`image_dimensions_too_large` is an HTTP 400 error code from the Claude Messages API (`POST /v1/messages`). It means the longest side of one or more images in the request exceeds the image size limit. The error's `paths` lists the affected images. Scale each one so that neither side exceeds `max_side_length_pixels`, or remove it from the request, and then retry.